**Pull request description: fix spinner that never clears on tool results (Claude Managed Agents, TypeScript)**

**Bug.** Our console shows a spinner beside each event we send to a session. For chat messages it cleared. For `user.custom_tool_result` it stayed forever.

**Cause.** The old code acknowledged an event only after seeing it with `processed_at` equal to `null` and then again with a value. That matches `user.message` and `user.interrupt`: each appears once with `null` while queued behind earlier events, and once with the ISO 8601 timestamp at which processing finished. Three types never have a queued sighting. `user.define_outcome`, `user.custom_tool_result` and `user.tool_result` are processed on receipt and echoed back with the timestamp filled in.

**Change.** State now depends on the field's current value only:

```ts
if (event.processed_at == null) onQueued(event.id)
else onProcessed(event.id, event.processed_at)
```

`onQueued` shows the spinner and `onProcessed` removes it. A populated `processed_at` on the very first sighting counts as acknowledged. This branch runs for each client-sent type that we display.

**Related change.** We draw a row optimistically, before the server replies, but `event.id` is assigned by the server. Linking the two is application-specific. The usual options are the return value of `events.send()` or FIFO ordering (first sent, first matched), and this PR switches the console to the return value.

**Not fixed here.** A `user.interrupt` sent while the session is paused at its budget is accepted and ignored, and it never shows up on the stream in either form. No `processed_at` logic can clear that row, so it needs its own handling in a follow-up.